**How do we stop people from switching back to the old setup?**

*We've moved from Claude Enterprise to Claude Desktop on a third-party provider and deliver settings by MDM, with a bootstrap server for one region. How do I keep users in the new deployment?*

Set `deploymentMode` to `3p` in the managed profile that sets your provider or bootstrap keys. That key needs Claude Desktop 4.16336.0 or later.

Until every device has updated, also set `disableDeploymentModeChooser` to `true` in the profile. Where you use a bootstrap server, set it in the server's response as well.

These two keys are for MDM and bootstrap server deployments of Claude Desktop on 3P only. Don't set either one on devices that use the Enterprise Admin Console, which has its own setting for this.